# Questions and answers: `server_tool_results` in the `anthropic_beta_agent` data source

The `anthropic_beta_agent` data source belongs to the Anthropic Terraform provider, which is in public beta, and it retrieves a Claude Managed Agents agent. These questions concern the read-only block `tools.agent_toolset_20260401.configs.web_fetch.url_sources.server_tool_results`.

**What does the block report?**
It states which of the web_search and web_fetch tools' results contribute URLs that the agent's web_fetch tool may fetch.

**What does a null value mean?**
Null means the block was not set, and that allows the results of both web_search and web_fetch.

**How is one tool's output left out?**
The `except` attribute has a `tools` list naming the tools whose results do not contribute. A list that leaves out web_search results looks like this:

```hcl
except = {
  tools = [
    { name = "web_search" }
  ]
}
```

**What limits apply to that list?**
It takes between 1 and 128 entries, and every entry has a different name. The same limits hold for `except.tools` under the sibling block `client_tool_results`, which covers custom tools.

**Can `except.tools` be empty to show that nothing is excluded?**
No. An empty list is rejected, and "all" is the way to leave out no tool's results.

**What fields are inside `all` and `none`?**
There are none. Both have empty nested schemas, in `server_tool_results` and in `client_tool_results` alike. A `tools` list appears just under `except` and under `only`, the attribute that names the tools whose results do contribute.